A graduate student is building a helper that lets Claude enlarge parts of plots from papers. He maintains a long hand-typed dictionary that describes his function's inputs, and it drifts out of date whenever he renames an argument.

In the Anthropic Python SDK, the `@beta_tool` decorator builds a tool's schema, the description of its inputs that Claude receives, from the function's signature and docstring. It is imported with `from anthropic import beta_tool`. The Claude Cookbook's zoom function describes each parameter in the docstring's `Args:` section:

```python
from anthropic import beta_tool

@beta_tool
def zoom(x1: int, y1: int, x2: int, y2: int, image_index: int = 0) -> list:
    """Zoom into a rectangular region of an image to see it magnified.

    Args:
        x1: Left edge of the region in pixels (origin is the image's top-left corner).
        y1: Top edge of the region in pixels.
        x2: Right edge of the region in pixels (must be greater than x1).
        y2: Bottom edge of the region in pixels (must be greater than y1).
        image_index: Which image to zoom into (0 for the first image, 1 for the second).
    """
```

The decorated function then goes into the `tools` list of the beta `client.beta.messages.tool_runner`.